# Planning Exercise: One Claude Platform Workspace per Project

An agency runs many client projects from a single Claude Platform organization and wants a workspace for each. The layout fits: workspaces separate projects, environments or teams while billing and administration remain centralized, and each new workspace can have its own members, service accounts, Developer API keys and resource limits.

**Question 1: How much room is left?** The agency has the default workspace, 940 other active workspaces and 200 archived ones. By default an organization may have 1,000 workspaces, and neither archived workspaces nor the default workspace count. Only the 940 count, which leaves room for 60. The 61st creation would fail with a `400` error and the message `Workspace limit reached`. If the agency expects 100 new projects, it should contact its account team for more.

**Question 2: Who has access to a new workspace automatically?** Organization admins do, as Workspace Admins, and organization billing members do, with Workspace Billing access. That billing role is inherited and cannot be assigned by hand. The project's engineers, whether organization users or organization developers, must be added explicitly each time. This answer assumes roles assigned in the Claude Console; on Claude Platform on AWS and Claude Models on Google Cloud (Anthropic managed), cloud IAM controls access.

**Question 3: Can the project lead add a service account?** The lead is a Workspace Admin whose organization role is user, so no. The task needs an organization admin, or an organization developer who is a Workspace Admin in that workspace. That person opens the Console's Service accounts page (`platform.claude.com/keys/service-accounts`), selects **Add to workspace** in the account's menu or on its own page, and filters the list by workspace to verify the result.